An enablement lead named Hana is preparing internal training on the Claude add-in for Word. She wants real examples of what colleagues asked, which documents they worked in, and what Claude wrote back, and she asks the IT team whether their trace data holds all three.

With a custom OpenTelemetry collector, available to Claude Enterprise organizations and direct-provider deployments (Amazon Bedrock, Google Vertex AI, or a gateway), Office agents deliver two of the three. The collector receives all span attributes, meaning the fields recorded on each step of a trace, and none are redacted or filtered. That covers user-generated content: prompt text, tool inputs and outputs, document URLs, and filenames. Her organization owns this data.

The missing piece is Claude's reply. Assistant response text is not included in the emitted span data, so Hana can pull prompts and tool activity from the traces but not the answers themselves.